A company sells a coding agent that runs in a separate sandbox for each client. The agent executes code that the team didn't write, and the lead developer worries that one compromised sandbox could run up charges against every client.

Linked billing, part of the Claude Platform OAuth beta, addresses this with a separate credential for each customer. Every customer linked through it comes with their own OAuth access token, and that token can bill only that one customer. The developer gives a client's sandbox that client's access token for its calls to Claude. If the code in the sandbox has a bug or leaks the token, the charges can land only on that customer.

The same approach fits a single-tenant deployment, or any case where code that the company doesn't fully control calls Claude on behalf of one customer.